Legacy ZDR matters for async tools in Claude Managed Agents in exactly one case. ZDR stands for zero data retention, and async tools (a beta feature that lets an agent continue while its tool calls run) are eligible for it only with self-hosted Managed Agents under Legacy ZDR. Any other setup is not eligible for ZDR. This exception says nothing about HIPAA: that status is "Not eligible", with no exception listed.